**Claude Opus 4.8 versus Opus 4.7 at default effort**

Claude Opus 4.8, run at its default effort setting, produced better results than Claude Opus 4.7 at its own default effort setting on the same task, while using about the same number of tokens. The finding comes from Anthropic's testing and was reported by Lydia Hallie of the Claude Code team in "Choosing a Claude model and effort level in Claude Code," published July 7, 2026, following the launch of Opus 4.8. Effort is the setting that governs how much work Claude does on a request.